**Counting profiles customer by customer**

Take three of your customers who receive Enterprise Frontier Safeguards (EFS), one of which also serves Claude to customers of its own. That customer needs two user profiles and the others need one each, for a total of four. None of their traffic may be pooled under a shared user profile covering several of these end customers. This is how profiles are allocated when the offering is classified as promptable.